**The "per-turn effort" 400 error explained**

`output_config.effort requires a model that supports per-turn effort; this model does not` is the 400 error for a per-message effort change (a beta that sets effort through a `system` message) aimed at a model lacking the feature. Claude Fable 5 is one such model. Amazon Bedrock words the failure differently: unsupported models there return `Extra inputs are not permitted`, and Claude Opus 5 returns that text on Bedrock as well.